**From token budgets to effort levels: controlling extended thinking in the Claude API**

Extended thinking is the reasoning a Claude model does before its answer. The Claude API has two ways of configuring it, and the model determines which one applies. The examples use the TypeScript SDK.

The first way belongs to older models. The developer enables thinking and supplies a number of tokens:

```typescript
thinking: { type: "enabled", budget_tokens: 2048 }
```

That number has a floor of 1024, and it has to stay below the request's `max_tokens`. With `max_tokens: 16000`, a budget of 2048 satisfies both conditions.

The second way is adaptive thinking, which carries no fixed budget. It is the recommended mode on Fable / Mythos 5/5.1/5.2, Opus 4.6+ and Sonnet 4.6+:

```typescript
thinking: { type: "adaptive" },
output_config: { effort: "high" }
```

Here the developer names a level instead of a count. `output_config.effort` takes one of five values: `low`, `medium`, `high`, `xhigh` or `max`.

The boundary between the two approaches falls across specific versions. Opus 4.6 and Sonnet 4.6 mark the transition: `budget_tokens` is deprecated on both. On Fable / Mythos 5/5.1/5.2, Opus 4.7+ and Sonnet 5+ the parameter is gone, and a request that includes it fails with a 400 error.

Claude Haiku 5.5 sits on the adaptive side as well. Adaptive thinking is the only kind it supports, it is active by default, and `budget_tokens` draws a 400 from it. Code that was written for an older model and later pointed at Claude Haiku 5.5 therefore has to lose its budget.